During an architecture review, a staff engineer wants to attach a note to one module, see which modules already have notes, and remove a note he no longer stands by. The code map template in the playground skill of Anthropic's Playground plugin (claude-plugins-official repository) calls click-to-comment the key differentiator for code maps. Clicking a node opens a modal showing the component name, its file path and a textarea. Saving adds the comment to the comments list and gives the node a visual indicator, a colored border. The sidebar lists every comment with the component name, a preview of the text and a delete button. Deleting a comment removes it from the list, updates the node's appearance and regenerates the prompt.